**Which comes first? A Tunnels API key was stored on a server that someone may have broken into. Claude Enterprise, research preview MCP tunnel, Beta token visible on its page.**

Revoking the keys comes first. On the **Tunnels** page in claude.ai (**Organization settings > Tunnels**), an Owner selects **Manage keys** under **Tunnels API** and revokes each active key, not only the one on that server.

After that, take the applicable cases in this order:

1. **Cluster, host or Owner's account:** follow the procedure for a compromised MCP tunnel.
2. **Key:** treat each tunnel's Beta token as exposed, follow the beta tunnel steps for any tunnel marked "This is a beta tunnel", and then check each tunnel.

Both cases apply to you. The same sequence holds when the page says "Use connect tokens for this tunnel".